**Q: Sometimes `s` and `e` don't switch tabs in the MCP Inspector TUI. Bug?**

That behavior is intended. In the MCP Inspector's terminal interface, `s` normally opens Tasks and `e` opens Events, but both letters double as local actions in one pane each. While the Auth pane is focused, `s` clears OAuth state, which also disconnects a live connection, so take care with it. While the Info pane is focused, `e` edits the roots the client advertises. Neither key switches tabs in those panes.

The `c` key has two meanings as well. It connects only when the server is disconnected, and it refreshes the Server Card while the Info pane of a connected server is focused. Because one needs a disconnected server and the other a connected one, they never collide.